An intern at a sports-analytics startup is told to build a new scouting-report generator "the same way as the old ones". The old services name `claude-fable-5` and `claude-mythos-5`, and the intern is about to paste one of them in.

Those IDs belong to Claude Fable 5 and Claude Mythos 5, which are older versions on the Claude API. They are still served, so the existing services can go on calling them, and someone who asks for "fable 5" or "mythos 5" by name gets exactly these IDs.

For new work, though, the preferred model over both is Claude Fable 5.2. The intern's Python settings for the generator should read:

```python
SCOUTING_MODEL = "claude-fable-5-2"
```

The version matters when reading requests, too: "fable" alone means `claude-fable-5-2`, while "fable 5" means the older `claude-fable-5`.